**Capitalization errors just mean capitalizing costs that should have been expensed, per Anthropic's journal-entry-prep skill. Yes? And what's the intercompany item about?**

That covers only half of it. The journal-entry-prep skill in Anthropic's Finance & Accounting plugin defines capitalization errors in both directions: "Expenses that should be capitalized, or capitalized items that should be expensed." A reviewer therefore checks for costs wrongly booked as expense as well as items wrongly capitalized. The intercompany item is called missing intercompany elimination, and it refers to entries between entities that have no corresponding elimination. Both are among the 12 common errors that the skill says to check for in journal entries.